Does an unfinished tool call cause Claude Platform to keep extra data? Without a message thread it does not: the API reads a call's state only from the conversation, and the feature adds no storage. Put the same conversation on a message thread and the thread's retention covers all of it, running calls too, and threads don't qualify for zero data retention (ZDR). These terms describe async tools on the Messages API, where a `tool_result` block with `status: "running"` holds a call open. The feature itself is ZDR eligible, subject to restrictions on Covered Models.